**Fix, re-measure, keep or revert: the repair loop**

This loop adapts a Claude API harness (the code that builds requests) to preserved thinking, the check on models such as Claude Fable 5.2 and Claude Haiku 5.5 that invalidates `thinking` blocks after an edit to history already sent. Each pass takes one cause, such as truncation or a re-rendered system prompt, and addresses it in a diff containing nothing else. The diff is measured, then retained or rolled back. Isolation means a rollback removes only that repair, and any gain in the measurements belongs to one identifiable change.